**Q: Checking my understanding of Anthropic's clinical-trial-protocol skill: participants are randomized once they've consented and been confirmed eligible, but before they're dosed. Correct? And who does the randomizing?**

You have the timing right. The guidance for protocol Section 6.4 in this skill (anthropics/healthcare repository) places randomization after consent and eligibility confirmation and before the first dose. On your second point, a randomized protocol has to state who performs randomization, and the skill's options are an independent statistician, a central randomization service or the pharmacy. Section 6.4 also addresses the security of the randomization code. The code is to be sealed and stored securely, with access restricted to authorized unblinded personnel only.